**Q: I'm new to agentic coding. Anthropic published numbers on how Claude Code use changed in 2026. What did it conclude, and what should I do about it?**

Anthropic read its March to September 2026 Claude Code trends, which included longer work per prompt and 2.6x more context per request, as developers aiming a harder-working, better-informed Claude at bigger, more open-ended tasks. In such sessions, it said, the economic impact of context engineering (deciding what information the model is given) compounds.

Its advice had two parts. Make sure all the context you provide is necessary, and make sure as much of it as possible is read from cache, since cached tokens are reread at a lower price.